**An authentication failure that isn't a bad deploy**

Right after a release, a pottery supply shop's product Q&A bot starts logging `401 authentication_error` for one wholesaler, and the on-call engineer prepares a rollback. The wholesaler had been unlinked an hour earlier.

With Linked billing in Claude Platform OAuth (beta), requests can bill a customer's own Claude organization while a connection is active. Once the customer is unlinked, a request that bills them gets `403 user_profile_billing_not_authorized`. A request sent with the customer's access token can get `401 authentication_error` instead, and this bot authenticates that way.

Error handling for customer-billed requests should expect either code after an unlink. The ended connection's OAuth tokens no longer work, so the engineer can delete the wholesaler's tokens from the secret store instead of retrying with them.